**Metadata covered by a cloud control**

Some deployments of Claude Code self-hosted runners rely on a cloud control to cover metadata. There, the test that matters is whether any credentials or token are returned, and none should be. Make that check in place of trusting the script's verdict, because the script can show `FAIL` for these addresses in such a setup. The affected output is the set of `cloud credentials` lines printed by the egress check script, `egress-check.sh`, used with the self-hosted Agent Proxy (public beta).